The `compaction` parameter of the Claude Messages API belongs to compaction on demand, and it conflicts with async tool results. If `messages` contain a running result or a late result, a request that sets it gets the 400 error `` `compaction` cannot be used with a running or late `tool_result` ``. The conflict persists even after every async call has ended. The fix is to leave the `compaction` parameter out of the request.